Every Monday a technical writer opens a text file, copies a long paragraph telling Claude to act as an editor and answer in numbered findings, and pastes it into Claude Code. She does the same in three other repositories.

What she has built by hand is an output style. In Claude Code and the Claude Agent SDK, output styles are saved sets of instructions that change Claude's role, tone, and output format, and they can be reused across sessions and projects. Each one is a markdown file: frontmatter with metadata such as `name` and `description` comes first, and the prompt content follows.

```markdown
---
name: Docs Editor
description: Edits documentation drafts
---

You are a documentation editor. Report findings as a numbered list.
```

Saved in `~/.claude/output-styles/`, the style is available in every project. A custom style leaves out Claude Code's software engineering instructions unless its frontmatter sets `keep-coding-instructions: true`.